A task that reaches beyond webpages and requires an entire desktop falls outside what the Claude Platform browser use tool is chosen for. Desktop work goes to a different tool, one where Claude has only screenshots to look at and coordinates to act on, without the structural view of a page that browser use provides. That tool is the computer use tool.